**Suggestions look stale after a long stretch away**

Peter leaves Claude Code running in a terminal through the afternoon while background jobs and scheduled tasks check on a deployment. Glancing at the window from across the room, he noticed that the suggested next message was not changing after every turn, and he wondered whether something had frozen.

This is how prompt suggestions in the terminal now pace themselves. Claude Code 2.1.325 (November 13, 2026) changed them to refresh less often after 8 turns in a row started by background or scheduled tasks. The purpose is to save usage while nobody is interacting.

The slower pace lasts until the user presses a key or returns to the terminal. Peter has nothing to configure: coming back to the window or typing ends the reduced refresh rate.